**What are Artifacts in Gumloop?**

Artifacts is the Gumloop feature that converts what an agent produces into other forms. Gumloop is an AI agent platform listed on the Claude Marketplace as "Powered by Claude," and its listing describes the feature in one sentence: "Turn agent output into versioned files, live dashboards, and interactive tools." That gives three kinds of result. Agent output can become a file that has versions, a dashboard that is live, or a tool that people interact with.